**How an MCP server signals that more results remain**

When a Model Context Protocol (MCP) server has returned only part of a list, it needs a way to tell the client that there is more. It does so in the response itself: alongside the current page of results, it adds an opaque string token marking a position in the result set. Sending such a response is what starts pagination in specification version 2026-07-28. The optional field that holds the token is named `nextCursor`, for example `"nextCursor": "eyJwYWdlIjogM30="`.